Because the pilot in Step 2 must run with command bans already in force, the deny rules for a migration have to be in place before prompt 03, and the human is the one who puts them there. They stay on until Step 4 (prompt 05) is through. When Step 6's fix loops begin, the denies on test commands are switched back on. This is the timing that the Claude Code Migration Kit, Anthropic's starter kit for language migrations, gives for its `settings.json` file.